**I've been scraping the text output of `claude plugin validate` with regexes in our build tooling. Any machine-readable option?**

Pass `--json`, and Claude Code outputs the validation report as one JSON object:

```bash
claude plugin validate ./my-plugin --json
```

The exit codes are the same as in a normal run: `0` when validation passes, `1` when it fails, and `2` for an unexpected error in the validator. Any logic your tooling already has around the exit status keeps working, and only the parsing of the report changes.

The flag requires Claude Code v2.1.259 or later, so confirm that your build machines run at least that version before you switch the scripts over.